**Is Topaz the only video upscaler QuickDesign offers?**

No. The QuickDesign skill describes `bytedance-video-upscale` as a sibling of `topaz-video-upscale`, the Topaz upscaling model. The two are similar, but the ByteDance model has a different cost ladder and also carries a `pro_multiplier`. For reference, the Topaz ladder is 1 credit per second at 720p, 2 at 1080p and 8 at 4K. To compare the two models, ask the QuickDesign CLI for costs across the `video_upscale` category:

```bash
quickdesign cost --category video_upscale
```